**I was going to attach 30 MCP servers to one agent in Claude Managed Agents. The tool limit is 256, so that fits, yes?**

No. The 256 figure applies to the `tools` array only. Each array on an agent in Managed Agents (beta, header `managed-agents-2026-04-01`) has its own cap: 256 entries for `tools`, 500 for `skills` and 20 for `mcp_servers`. Thirty servers is ten over the limit.

Within those 20, every server needs a `name` that no other server on the agent uses. An entry looks like this:

```json
"mcp_servers": [
  { "type": "url", "name": "github", "url": "https://api.githubcopilot.com/mcp/" }
]
```

A second entry on the same agent could not also be called `github`.